`HookInput` is the type of the argument that a programmatic hook callback receives in the TypeScript Claude Agent SDK. It is a discriminated union on `hook_event_name`, so narrowing on that field gives TypeScript the right `tool_input` shape for the event. The callback is async and resolves to a `HookJSONOutput`. It is registered in the `query()` options as `hooks: { PreToolUse: [{ matcher: "Bash", hooks: [auditBash] }] }`.

```typescript
import { type HookInput, type HookJSONOutput } from "@anthropic-ai/claude-agent-sdk";

const auditBash = async (input: HookInput): Promise<HookJSONOutput> => {
  if (input.hook_event_name !== "PreToolUse") return {};
  const toolInput = input.tool_input as { command?: string };
  console.log(toolInput.command);
  return {};
};
```